An editor at a local newspaper halts a fact-checking agent two paragraphs into a long feature. Moments later the story shows a green "Checked" badge. The newsroom's backend reads events until the turn is over, looks at why it ended, and treats a normal ending as success.

Claude Managed Agents (beta) has no stop reason reserved for interruption. A turn cut short by `user.interrupt` ends with `stop_reason: end_turn`, the same value as a turn that finishes by itself. That reading loop, called a drain loop, cannot separate the two cases from `stop_reason` alone, so the client must remember that it sent the interrupt. In TypeScript:

```ts
const interrupted = new Set<string>();

async function halt(sessionId: string) {
  interrupted.add(sessionId);
  await client.beta.sessions.events.send(sessionId, {
    events: [{ type: 'user.interrupt' }],
  });
}
```

On `end_turn`, award the badge only when the session is absent from `interrupted`, and clear the entry before the next turn.